**What is the itinovo CRM plugin, and who is it meant for?**

itinovo CRM is a plugin listed in the Claude marketplace. It lets you work on itinovo, a CRM (customer relationship management system) for travel agencies, tour operators and DMCs, by talking to Claude. The plugin's listing, which has an "Add to Claude" button, shows a connector named Itinovo Crm together with skills such as `import-clients`, `follow-up-open-quotes` and `confirm-with-suppliers`. The tasks it describes are those of a travel business: drafting quotes from client requests, loading supplier price lists, preparing documents for departures and reviewing the agency's numbers.